**Q: An admin asked me for the SHA-256 hash of our tunnel's `ca.crt`. My OpenSSL output has colons and capital letters. What should I run for a Claude Enterprise MCP tunnel?**

Change into the directory that holds `ca.crt`, the certificate of your certificate authority (CA), and use this pipeline with OpenSSL 3:

```bash
openssl x509 -in ca.crt -noout -fingerprint -sha256 | cut -d= -f2 | tr -d : | tr A-F a-f
```

The `openssl x509` part prints the SHA-256 fingerprint. After that, `cut` keeps only the value following the equals sign, the first `tr` strips the colons, and the second lowercases the hex letters. You compare the result with the fingerprint that an Owner sees on the tunnel's page in claude.ai, both when adding a CA and when confirming that one is active.